**What a long-running Claude chat can use, and at what status**

Adding a system message partway through a conversation is the one long-conversation feature here that is not marked beta. Limiting a system message to a turn (turn-scoped system messages) or changing tools partway through (mid-conversation tool changes) is beta. So is compaction, whether on-demand or threshold, and the same goes for Resumable Messages, message threads and context editing. All of them are supported Messages API features of Claude Models on Google Cloud (Anthropic managed), the Claude API that Anthropic operates and a Google Cloud project reaches.